A platform engineer notices that teammates leave Claude Code running with no approval step inside their dev containers, which are isolated Docker environments, while those containers can still call any address on the internet. She wants to shrink what such a session could touch.

Running Claude Code with `--dangerously-skip-permissions` takes away the opportunity to review tool calls before they run, and Claude can reach whatever the container's network policy allows. The flag should therefore be paired with network egress restrictions, meaning limits on the container's outbound traffic.

She can limit outbound traffic to only the domains Claude Code needs. The reference container in the `anthropics/claude-code` repository does this with its `init-firewall.sh` script, and adds the `NET_ADMIN` and `NET_RAW` capabilities through `runArgs` because a firewall inside a container needs extra permissions. Her organization's own network controls can do the job instead.